Model IDs on Claude Platform on AWS have no prefix, as in `claude-haiku-4-5`. Amazon Bedrock writes the same model differently in each of its integrations. With `bedrock-mantle` the ID is `anthropic.claude-haiku-4-5`. With `bedrock-runtime` it is `anthropic.claude-haiku-4-5-20251001-v1:0`, preceded by an inference profile prefix of `us.` or `global.`. Model IDs are therefore among the values to replace in a migration from Bedrock.